Several hourly test reports are missing from Owen's afternoon, and he can't tell whether his prompt is broken or something else got in the way. He is a QA engineer who runs the job as a local scheduled task in Claude Code Desktop.

The task's history explains the gaps. It includes skipped runs, and hovering over a skipped entry shows why that run didn't happen. There are three reasons it can show:

- The computer was asleep.
- The previous run was still in progress.
- Other scheduled tasks were already running.

Owen opens the **Code** tab, clicks **Scheduled** (or **Routines**, if his app has the earlier name), clicks the task, and hovers over each skipped row. If sleep is the cause, the **Keep computer awake** setting prevents idle-sleep, although closing the laptop lid still puts the machine to sleep.